A coding agent that opens files one call at a time over a long loop, where an earlier model requested several together, may be showing a model-specific behavior. It is most visible when upcoming reads are only implied: custom coding agents, harnesses built on bash and a text editor, and computer use. The remedy is a prompt instruction telling the model to batch independent tool calls. The model in question is Claude Fable 5.1, whose standard function calling is unaffected.